**Which user-tier plugin may register tools under an organization plugin's name**

Sharing a name with an organization's Claude Code plugin is not enough to register tools under it. A copy from a different marketplace fails, a name that merely folds to the organization's fails, and a plugin loaded with `--plugin-dir` fails because its id is always `<name>@inline`. A listing only in `prependPlugins` or `appendPlugins` does not help either. What sec-default's `tool.register` hook requires is that the engine-recorded id `<name>@<marketplace>`, taken from the loader's resolved settings key and not the manifest, be turned on in managed `enabledPlugins`, compared after NFC and lower-casing. The last at-sign ends the name.